**My model, effort and thinking sweep on the Claude API left three configurations standing. Is testing the change bundles on the leader enough?**

Run them on all three. In a measured latency search, each combination (a set of changes switched on together) runs on every configuration carried forward from the sweep, because a change measured on one model is only an estimate on another. Put the results in one table. If a combination includes per-message effort, reset it to the effort levels that each configuration accepts instead of copying values across. Should the budget fall short, cut changes first, and only then configurations, keeping the best for each of the search's two results.